**Finding the specific error code after a failed Claude API file deletion**

*Q: So my delete call to the Claude API came back with a 400, and a teammate asked whether it was `organization_on_hold`. I've been staring at the status line and see nothing like that. Where would the code even show up?*

A: Look in the response body. For the Delete File endpoint (`DELETE /v1/files/{file_id}`), a specific error code is the value of `error.details.error_code`. Start at the `error` object, go into `details`, and read `error_code`. That field is where `organization_on_hold` would appear, as would `cmek_key_disabled`, `cmek_key_network_blocked` or `claude_code_key_creator_not_member`. All four come with HTTP status 400, which is why the status line doesn't answer your teammate's question. The endpoint can also return the general HTTP errors that apply to any method.